**Does it matter how I give the Anthropic SDK my key?**

*Some of our services pass the key in code, some use the env var, and the Java one uses a system property. Do any of those still end up in the old header?*

All three routes lead to `Authorization: Bearer <key>` in the Anthropic SDKs for Claude API version `2026-10-21`. The change covers:

- the client's key option: `api_key` (Python), `apiKey` (TypeScript, PHP, Java), `ApiKey` (C#), `option.WithAPIKey` (Go), and `api_key:` (Ruby)
- the `ANTHROPIC_API_KEY` environment variable
- Java's `anthropic.apiKey` system property

In Python, TypeScript, C#, Java, PHP, and Ruby, `Authorization` is the header that the auth token option (`auth_token`, `authToken`, or `AuthToken`) already uses. Foundry clients are configured separately and send their key as `x-api-key`.